Producing a printed evaluation report for the example calculator takes three Python statements in the Claude Cookbook "Tool evaluation" notebook (September 10, 2025). One wraps the calculator's tool definition in a list, another runs the tasks stored in `evaluation.xml` against that list, and the last writes the resulting text to the output. The middle statement is the call to `run_evaluation`, which receives `eval_path` and `tools` as keyword arguments.

```python
tools = [calculator_tool]
report = run_evaluation(eval_path="evaluation.xml", tools=tools)
print(report)
```